Fast mode can go missing when Claude Code runs behind an LLM gateway, because the availability check bypasses `ANTHROPIC_BASE_URL` and contacts `api.anthropic.com` itself. The check may fail, be intercepted, or be skipped when no Anthropic credential is present. This affects organizations whose network blocks or intercepts direct traffic to that host. It also affects those whose developers have only `ANTHROPIC_AUTH_TOKEN`, or a key issued by the gateway and supplied through `ANTHROPIC_API_KEY` or an `apiKeyHelper` command. To bring fast mode back, set `CLAUDE_CODE_SKIP_FAST_MODE_NETWORK_ERRORS` or `CLAUDE_CODE_SKIP_FAST_MODE_ORG_CHECK`; which one fits depends on the configuration.